**Guarding a UI-annotation tool against silent downscaling**

*We draw overlays from the coordinates Claude Opus 5.6 returns. Once in a while someone uploads a huge image and every overlay drifts. I'd rather get an exception than bad data.*

Mark the image block with `"oversized_image": "error"`, which belongs to the block's `transformations` field. The Claude API then rejects an image that's too large with an error, where it would normally resize it.

The drift has a simple cause: the pixel coordinates Claude returns refer to the image it processes after resizing, not to your upload. Claude Opus 5.6 is on the high-resolution tier, limited to 2,576 px on the long edge and 4,784 visual tokens. Catch the error, resize the file yourself, and resend it.